An IT administrator at a research hospital is preparing a laptop for an investigator who wants Claude's help drafting a study plan. He asks what must be set up so that existing trials can be looked up.

The clinical-trial-protocol-skill from Anthropic's life-sciences repository lists the clinical trials MCP server as a required prerequisite. This server supplies the tools the skill uses for trial research, `search_clinical_trials` and `get_trial_details`.

There are two ways to install it. He can drag and drop the `.mcpb` file into Claude Desktop, or he can configure the server manually in Claude Desktop settings. Verification is built into the workflow: Step 1 of the skill, the step that researches similar protocols, automatically tests MCP connectivity at startup.